The Yardi Deal Manager plugin for Claude lets users ask questions about five kinds of leasing information: deals, tenants, properties, vacancies and CRM records. Questions are asked conversationally against the user's connected Yardi Deal Manager data. Its Claude marketplace listing claims that users "get clear answers instantly" when they ask about these subjects.